A tenant admin who works with a screen reader had trouble telling things apart when managing Claude. Rows of identical buttons sounded the same, several open browser tabs were hard to distinguish, and moving forward in a guided setup left her hunting for where the new step began.

Claude for Government addressed these problems in release 2026.08.26.1, which improved screen reader support in the Admin Console in three ways:

- Dialog options, repeated buttons, and usage meters began to be announced with distinct names.
- Every page received its own browser title.
- The setup wizards began moving keyboard focus to the new step's heading when the step changes.

In practice, she can identify an Admin Console tab by its title, hear which repeated button she has reached, and start reading a wizard step from its heading right after she changes steps.